An automated test for a ski-conditions briefing agent asserts that the agent opened at least one resort page, and it fails on every run because the counter it checks stays at zero. The test reads `usage.server_tool_use` from a Claude Managed Agents (beta) session:

```json
"server_tool_use": {
  "web_search_requests": 3,
  "web_fetch_requests": 0
}
```

These counts of server-executed tool requests exist for pricing. Web fetch requests have no per-request charge and aren't metered, so `web_fetch_requests` reads `0` and proves nothing about whether a fetch took place. Web searches are treated differently: `web_search_requests` counts them, and each one is priced into the session's list cost. The assertion should be dropped or based on something else. Developers and Admins can check the tool calls themselves in the transcript of the Claude Console session viewer.